The Enterprise Search plugin in anthropics/knowledge-work-plugins defines seven connector categories, each paired with a placeholder that stands for the tool a user connects. They are chat (`~~chat`), email (`~~email`), cloud storage (`~~cloud storage`), knowledge base (`~~knowledge base`), project tracker (`~~project tracker`), CRM (`~~CRM`) and office suite (`~~office suite`).